An administrator wants last Monday's artifact activity for the marketing team only. One employee left that team's group at noon UTC on Monday, and the administrator's records list the group by a plain UUID.

The `rbac_group_id` filter of Get Artifact Activity, the beta Claude API endpoint `GET /v1/organizations/analytics/artifacts`, covers both points. It accepts either the tagged id of an RBAC (role-based access control) group, in the form `rbac_group_...` as emitted in responses and by the spend-limits API, or a bare group UUID, so her UUID works as it is. Matching follows time-of-usage attribution: it includes users who held the group at any point during each covered UTC day. The employee who left at noon therefore still matches for Monday.

```bash
curl -G https://api.anthropic.com/v1/organizations/analytics/artifacts \
    -H "Authorization: Bearer $ANTHROPIC_API_KEY" \
    -d 'date=2026-08-31' \
    -d "filter[]=rbac_group_id:$GROUP_ID"
```